The standard operating procedure (SOP) template of `/process-doc`, a skill in Anthropic's Operations plugin, uses tables for two of its later sections. Exceptions and Edge Cases pairs each scenario with what to do about it. Metrics lists each metric along with its target and how to measure it.

```markdown
### Exceptions and Edge Cases
| Scenario | What to Do |
|---|---|
| [Exception] | [How to handle it] |

### Metrics
| Metric | Target | How to Measure |
|---|---|---|
| [Metric] | [Target] | [Method] |
```